Four colleagues at a training company bring four questions to the same developer. The office manager asks how busy each day was. A course instructor asks who came to Tuesday's class and when they left. The marketing coordinator asks what the audience answered during a public online event. The accountant asks for usage figures to bill against. The usage-reporting guide in the Zoom plugin, a partner-built plugin in Anthropic's knowledge-work-plugins repository, lists one Zoom report type for each of them. Daily usage gives meetings per day and minutes used. Meeting details gives the participant list with join and leave times. Webinar reports hold attendee, Q&A and poll data. Billing reports give usage for billing purposes. Those four types make up the guide's whole list.